**After the engineers, how did World Wide Technology get Claude to everybody else, and what did regular employees actually receive?**

World Wide Technology (WWT) extended Claude to the rest of the company in April, following its engineers' start in February 2026. According to Anthropic's case study, a workforce AI summit gave every employee Claude Cowork, Claude Code and Claude's premium models. The rollout also included an environment where employees can publish and host the applications they build. That hosting environment meant a business team with an idea no longer had to wait in IT's queue to see it working.